# Troubleshooting GitHub repositories in Claude Managed Agents

These entries cover sessions that mount a repository through a `github_repository` entry in the `resources` array.

**The agent cloned the repository but cannot push.** Check the permission level of the fine-grained Personal Access Token passed as `authorization_token`. At `Contents: Read` it allows cloning and nothing further. Pushing changes and creating pull requests call for `Contents: Read and write`. You can swap in a new token without ending the session by calling `client.beta.sessions.resources.update(resource_id, {session_id, authorization_token})` in the TypeScript SDK. If you did not save the resource `id` from session creation, `resources.list()` returns it.

**The branch is pushed, yet no pull request exists.** A mounted repository provides the filesystem and git, and it stops there. Pull requests require GitHub MCP server access as well. Confirm that `client.beta.agents.create()` received both of these pieces, with the toolset entry beside `agent_toolset_20260401`:

```ts
mcp_servers: [
  { type: 'url', name: 'github', url: 'https://api.githubcopilot.com/mcp/' },
],
// inside tools:
{ type: 'mcp_toolset', mcp_server_name: 'github' },
```

The server declaration holds no auth. The MCP credential belongs in a vault attached to the session through `vault_ids`.

**A skill committed during the session is not picked up.** Skills in the repository's root `.claude/skills` directory are discovered a single time per session, using the state checked out when the session started. Later commits are not scanned, so start another session to load the new skill. This loading also happens in cloud sandboxes only.

**The wrong repository is mounted.** Repositories stay attached for the life of the session. Create a new session with the corrected `resources` list.